**Requirements for the Tunnels page**

**Tunnels** is the page under **Organization settings** in claude.ai from which MCP tunnel pages open. If it's missing, or its link opens another settings page, verify two things:

1. You're an Owner in an organization on the Enterprise plan.
2. No compliance configuration rules out tunnels.

If both hold, ask your Anthropic account team for access to MCP tunnels.